Whatever algorithm a login token announces, a band-rehearsal booking tool's homemade verifier goes along with it. The developer reasoned that the token knows how it was signed.

Manual verification for Sign in with Claude, a Beta Service subject to change, is stricter than that. The `alg` field in the ID token's header names the signing algorithm, and the app must check it against a known value: the **ID token signing algorithm** shown on the app's **Settings** tab in the Claude Console. A token with any other `alg` gets rejected. If the tab shows ES256, an RS256 token fails, and the reverse holds as well.

One exception applies. During an algorithm switch, which takes effect within 2 minutes, a token might use either algorithm, so the verifier should accept both ES256 and RS256 for that period.